An invoicing service written in Go lets Claude add up line items through a custom tool. The developer can see that a reply holds several pieces, but cannot tell which piece is the request to run the tool or how to get its arguments into a struct.

In the Anthropic Go SDK, each entry of `resp.Content` is a `ContentBlockUnion`, a flattened struct that covers every kind of block. `block.AsAny()` returns the actual variant, so a type switch picks out `anthropic.ToolUseBlock`, which is Claude's tool call. On that variant, `variant.JSON.Input.Raw()` gives the tool input as a raw JSON string, ready for `json.Unmarshal`:

```go
for _, block := range resp.Content {
    switch variant := block.AsAny().(type) {
    case anthropic.ToolUseBlock:
        var in struct {
            A int `json:"a"`
            B int `json:"b"`
        }
        if err := json.Unmarshal([]byte(variant.JSON.Input.Raw()), &in); err != nil {
            log.Fatal(err)
        }
    }
}
```